Halfway through the month, Aisha, who handles marketing for a bookshop chain, finds that one campaign has burned through its budget while a better-performing one is starved of money. The listing for Adspirer Social Ads, a Claude marketplace agent for Meta Ads (Facebook and Instagram) and TikTok Ads, describes budget work of this kind. It says Adspirer manages bids and bid strategies, paces spend so budgets land where the user wants them, and shifts money toward what is converting. It also flags anything that needs a human call, so decisions that should be Aisha's come back to her. The listing adds that the user sets the strategy and approves the moves.